**Decision guide: where to turn when a Claude Code install or login problem persists**

After the specific fixes for your error message have failed, four routes remain. Which one fits depends on how far Claude Code gets and on whether the fault lies with the install or with your account.

| Your situation | Route |
| :- | :- |
| The install or sign-in fails and the cause is unclear | GitHub issues |
| `claude --version` works, but something else is wrong | `claude doctor` |
| You can start a session | `/feedback` |
| The trouble is with your account | Anthropic support |

**GitHub issues.** Look through https://github.com/anthropics/claude-code/issues to see whether the problem is already known. If you open a new issue, include three things: your operating system, the install command you ran, and the full error output.

**`claude doctor`.** Once `claude --version` works, this shell command gives you an automated diagnostic report.

**`/feedback`.** This command is typed inside Claude Code, so it is available only when a session starts. Use it to report the problem.

**Anthropic support.** Some failures belong to the account and not to the install. A login loop, a subscription that isn't recognized, and a disabled organization are examples. Contact Anthropic support for these. The article "How to get support" at https://support.claude.com/en/articles/9015913-how-to-get-support lists the steps.